The office manager at a small advisory practice is writing a cheat sheet for new hires. One line is still blank: what should a person type to get Claude to start on a family's quarter-end performance document?

The answer is in the description of the client-report skill, part of the meeting-prep-agent plugin in Anthropic's anthropics/financial-services repository. That description lists five trigger phrases:

- "client report"
- "performance report"
- "quarterly report for [client]"
- "generate reports"
- "client statement"

In the third phrase, the bracketed word stands for the client's name, so a request about a household called the Parkers would read "quarterly report for the Parkers". The manager can copy all five onto the sheet. Each one points to the same skill, which produces client-facing reports with portfolio returns, allocation breakdowns and market commentary.